Any application that a user connects became searchable by Claude on May 1, 2025, the day Anthropic introduced Integrations for linking apps and tools to Claude. Before that expansion, Claude's report-writing investigations were supported by web search and Google Workspace. Those two were what the capability had at launch, and the capability is called Research.